An action can proceed unchecked in a Claude Desktop SSH remote session, because plugin hooks have no guarantee of running on the host. When a hook is unable to start there, the default is to let the action continue, and stopping it requires setting up a block for failed hooks. One hook type produces a notice, shown a single time: `A hook of the "<plugin>" plugin gave no usable answer, so it didn't check this action.` That notice belongs to `PreToolUse` hooks.